A platform engineer is stumped. Developers using Claude Code get a `403` with an HTML body reading `403 Forbidden`, yet the LLM gateway's logs show that no request arrived. Her quick curl test to the same gateway passes every time.

Something in front of the gateway, either a web application firewall or a reverse proxy, blocked the request body before the gateway saw it. Claude Code prompts contain XML-style tags and source code, and that content matches cross-site-scripting body rules. A short curl test doesn't trip those rules, so it gets through while a real session is rejected.

The remedy is in that front layer: exempt the gateway's `/v1/messages` path from request-body inspection.